How can a prefix match select exactly one subject? For Azure managed identities authenticating to the Claude API through Workload Identity Federation, Microsoft Entra's `sub` claim is a fixed-length canonical GUID, so a prefix containing all 36 characters of the object ID fits only that identity's subject. The guarantee comes from Entra's subject format rather than from the matching field itself. The federation rule field is `subject_prefix`, usable alongside the `claims` map or instead of it.